Someone who has never built a skill for Claude has several official documents to choose from and needs to know which to open first. The API docs are meant to be looked up as questions come up, so they are not the first read. The place to begin is the Best Practices Guide. That advice comes from the resources chapter of Anthropic's Complete Guide to Building Skills for Claude.